Maximum reach and maximum oversight come from different tool designs in an agent on the Claude API. If the goal is to let Claude do nearly anything, the cost is that every action reaches the harness, the code handling Claude's tool calls, as the same kind of opaque command string; that design is the bash tool. If the goal is control over one particular action, the harness needs typed arguments and a hook specific to that action, which is what a dedicated tool provides.